Mei-Ling oversees the web team at a regional newspaper and is an Owner on its Claude Enterprise account. She has never touched the setting for how closely code changes get checked, and a colleague asks her what the team is getting if nobody has picked anything. She would also like a middle course that is neither the cheapest nor the slowest.

The answer to both is Standard, one of the three review levels in Claude's Code Review. A review level determines how thorough the review is. Standard is the default, and the Review level menu in Code Review admin settings labels it "Standard (default)". Anthropic describes it as "a balance of depth, speed, and cost." The alternatives are Quick, the fastest and least costly level, and Deep, the most thorough one. If the balance suits a repository, Mei-Ling can leave that repository on Standard.